**Q: My MCP server only speaks protocol 2026-07-28. Will the Java client from the "Build an MCP client" tutorial connect to it?**

No. The Java version of that tutorial uses Model Context Protocol (MCP) version 2025-11-25, which is the version that the latest stable release of the MCP Java SDK supports. The client can connect to any server that accepts 2025-11-25. A server that accepts only 2026-07-28 is out of its reach.

What decides compatibility is whether the server accepts 2025-11-25 at all, so check which protocol versions your server accepts before you point the Java client at it. If 2025-11-25 is among them, the tutorial's Java client can connect.